A support team mentions Claude in their Slack channel and gets no help, only a notice saying the legacy bot is retired. They forward it to Marcus, who manages Claude Tag, the version of Claude that works in a team's Slack channels, for their organization.

The notice means the channel is still on Legacy, the earlier Claude in Slack. It may be set that way directly, or it may inherit the value from a scope above it.

Marcus opens the channel's page in the Claude Tag admin console, goes to the Advanced tab and sets `Claude Tag version` to `New`. If the Legacy value is inherited, he can instead make the same change where it originates: on the channel's workspace, or on the Slack page, which the earlier admin page calls `Default Slack access`. Either route brings Claude Tag back to the channel.